**Which version of Anthropic's `ant` CLI does an administrative task need?**

Organization administration features reached the `ant` CLI across several December 2026 releases. Match the task to the release that added it.

**Working with connectors or network access.** Version 2.18.0 (2026-12-09) added Connectors, Connector Requests and Connector Request Blocks to the Admin API, along with reading and replacing the IP allowlist. It also began saving the account ID with the login.

**Breaking down spending.** To filter or group the usage and cost reports by claude.ai Project or by Project tag, you need 2.19.0 (2026-12-10), which also added Project tags in the Admin API. Chat and session tags reached those reports in 2.20.0 (2026-12-14).

**Auditing keys.** Version 2.20.0 added `key_type`, filtering of the API key list by type and principal, and listing of Admin API keys. It also added reading, updating and deleting Admin API keys. Do not plan around deletion, however, since 2.23.0 (2026-12-21) removed the endpoint that deletes them.

**Managing telemetry destinations.** The beta destinations gained `delivery_health.traces` in 2.19.0. Support outside beta came with 2.21.0 (2026-12-16), so choose that version or a later one to avoid the beta.

**Distinguishing Amazon Bedrock callers.** IAM user and root user caller types for Amazon Bedrock were also added in 2.21.0.

**Setting zero data retention on a Workspace.** Version 2.22.0 (2026-12-18) added `none` as a value of the Workspace `safeguards_storage` setting, for zero data retention.